A nurse reviewer at a health plan has finished weighing an advance approval request for a member's procedure. The clinical judgment is done, but the paperwork remains, and he wants to know what will be prepared for him once the outcome is settled.

That stage is Subskill 2, "Decision & Notification," of the Prior Authorization Review Skill, a Claude Code skill in Anthropic's anthropics/healthcare repository. It generates the final authorization decision along with documentation that depends on the outcome. An approved request gets an authorization number. A denied request gets a denial rationale. A pended request, one held for more paperwork, gets specific documentation requests.

The subskill also generates a provider notification letter, documents a complete audit trail and creates a final decision package. The skill's recommendations are drafts that need review by appropriate professionals, and the payer stays responsible for the final decision.